`issuer`, `audience`, `subject` and `scope` fill the claims of the JSON Web Token (JWT) behind a Claude Tag `oauth2_jwt_bearer` credential: `iss`, `aud`, `sub` and `scope` respectively. The first two are required and the last two optional. `jwt_lifetime_seconds`, an optional integer defaulting to 300, controls how long the JWT is valid. Because `scope` is sent only inside the JWT, a service that doesn't read it there may grant more or less access than you asked for. The Claude Tag API is a beta for Claude Enterprise organizations only.